**Bedrock client changes in Anthropic Python SDK 2.22.0**

The Bedrock client, the part of the Anthropic Python SDK that works with Amazon Bedrock, gained support for token counting in version 2.22.0, released on 2026-12-16. A second Amazon Bedrock change landed in the same version: the API types added two caller types, one for an IAM user and one for the root user.